**`user_profile_billing_not_authorized` after a connection ends**

`user_profile_billing_not_authorized` is the error that refuses Claude API requests billed to a customer whose Linked billing connection has ended. Linked billing is the Claude Platform beta feature that charges an app's requests to a customer's organization. Refusals typically begin within about 10 seconds, provided that the app still exists and no new connection has replaced the ended one. A request that uses the ended connection's access token can receive a `401 authentication_error` instead.